`list_payroll_blockers` is the Gusto tool that the payroll-prep skill in Anthropic's Small Business plugin tells Claude to call before pulling anything from Gusto. Claude translates any blockers into plain English, because they decide whether the run stages in Gusto or ships as a run sheet. Next it pulls `list_employees` and `list_pay_schedules`. If either comes back empty for a company that reports a headcount, or if the blockers call errors, Claude stops the Gusto path, says so, and uses the run sheet path.